# If-then rules for protected health information on Claude in Microsoft Foundry

These rules concern organizations that handle protected health information (PHI) and call Claude through Microsoft Foundry. BAA stands for Business Associate Agreement.

1. **If the organization handles PHI,** then HIPAA readiness is the Anthropic arrangement to use. Legacy zero data retention (Legacy ZDR) is a separate arrangement and does not have to be added on top.
2. **If Claude in Microsoft Foundry is to count as an eligible service for HIPAA readiness,** then the organization needs a BAA with Anthropic and the HIPAA configuration enabled on its Azure subscription.
3. **If the deployment is hosted on Azure,** then a third item joins those two: a BAA with Microsoft.
4. **If the HIPAA configuration is not yet enabled on the subscription,** then the request goes through the Anthropic account team.
5. **If there is doubt about the requirements or about whether a feature is covered,** then the HIPAA Implementation Guide at https://trust.anthropic.com/resources is the reference.
6. **If someone opens a Claude Code session through Foundry,** then no PHI may go into it. HIPAA readiness leaves Claude Code through Microsoft Foundry uncovered, and satisfying rules 2 and 3 does not change that.
7. **If PHI is about to be sent for any workload,** then Anthropic's list of what HIPAA readiness does not cover should be read first, because Claude Code is only one of the exclusions.